**`llm_call` and `extract_xml`**

`llm_call` and `extract_xml` are Python helpers that the Claude Cookbook orchestrator-workers recipe (December 19, 2024) imports from its `util.py`. The first, `llm_call(prompt, system_prompt="", model="claude-sonnet-5-5")`, sends a prompt to Claude and returns the text response. The second, `extract_xml(text, tag)`, uses regex to extract the content of XML tags. Authentication is handled inside these utilities, which read `ANTHROPIC_API_KEY` from the environment.

```python
from util import extract_xml, llm_call
```